Chloe uses Claude Code's native installation on a Windows laptop, and her company accesses Claude through Vertex. After an update she presses alt+m to switch modes, as her cheat sheet says, and it no longer does the job. She also still pastes web pages into the chat by hand because she was once told that searching the web was unavailable on Vertex.

Both notes date from before Claude Code 2.0.31 (October 31, 2025). That release changed the mode-switching shortcut on the Windows native installation from alt+m to shift+tab, so Chloe should press shift+tab. It also added support for Web Search on Vertex, limited to supported models. Whether she can stop pasting pages therefore depends on the model she uses being one of those. The shortcut change was specific to the Windows native installation.